# Hand-written loop or tool runner? A decision guide for Claude SDK users

A tool-using agent on the Claude API needs something to drive the conversation between Claude and the application's tools. There are two ways to supply it.

**The hand-written loop.** Your code continues while `response.stop_reason == "tool_use"`. On each pass it produces a `tool_result` for every `tool_use` block in `response.content`, marking failures with `is_error`. It then adds the assistant's content and one user message holding all results to `messages`, and calls `client.messages.create` again with the same `tools`. Writing this exposes every piece of the protocol.

**The tool runner.** This SDK abstraction performs that cycle for you. You define tools as functions, hand over the list and collect the final message when the loop ends. Error wrapping, result formatting and conversation management happen internally, so a tool can raise an exception without you building a `tool_result`.

**What the switch buys.** A Python calendar agent on `claude-opus-5-6` with `create_calendar_event` and `list_calendar_events` gives identical output either way. The runner version is roughly half as long, contains no manual loop and keeps each schema beside the code that implements the tool.

**What to note first.** The runner sits in the beta messages namespace of each SDK:

| Language | Entry point |
|---|---|
| Python | `client.beta.messages.tool_runner()` |
| TypeScript | `client.beta.messages.toolRunner()` |
| Java | `client.beta().messages().toolRunner()` |
| PHP | `$client->beta->messages->toolRunner()` |
| C# | `client.Beta.Messages.ToolRunner()` |
| Go | `client.Beta.Messages.NewToolRunner()` |

Write the loop by hand to learn how `stop_reason`, `tool_use_id` matching and `is_error` fit together. Use the runner when you want that bookkeeping handled by the SDK.